**The five thread error codes and their side effects**

`thread_not_found` (404), `thread_fingerprint_mismatch`, `thread_already_continued`, `thread_continue_in_flight` and `thread_unsupported_request` (all 400) are the coded errors of message threads, a Claude Messages API beta that uses the header `message-threads-2026-08-12` to keep a conversation on the server. What they have in common is timing: the API returns each one before the model starts. A request that fails this way consumes no tokens and leaves the stored thread exactly as it was.